The Zoom plugin is a partner-built Claude plugin in Anthropic's knowledge-work-plugins GitHub repository, made for planning, building and debugging Zoom integrations. Its web Video SDK skill includes a React Hooks reference, stored at `partner-built/zoom-plugin/skills/video-sdk/web/examples/react-hooks.md`. That reference covers the package `@zoom/videosdk-react` and describes it as the official React SDK, one that provides custom hooks and components for integrating the Zoom Video SDK into React apps.